A developer advocate, Ingrid, wants stricter checks on the sample apps she publishes from her SDK repository. She plans to drop review instructions into the `samples/` folder.

That location won't work with Code Review, the Claude Code feature that reviews pull requests. It skips a `REVIEW.md`, the review-only instructions file, in or below subdirectories with these test, example and generated-code names:

- Tests: `test`, `tests`, `__tests__`, `testdata`, `fixtures`, `__fixtures__`, `golden`, `corpus`, `snapshots`, `__snapshots__`
- Examples: `example`, `examples`, `sample`, `samples`, `demo`, `demos`
- Generated code: `generated`

Each name matches a whole subdirectory name at any depth, regardless of case, and third-party directory names such as `vendor` are skipped too. Since `samples` is listed, Ingrid writes her checks in the root `REVIEW.md`. A parent subdirectory's `REVIEW.md` that Code Review reads would also do.